Developers at a game studio start sessions at claude.ai/code and find that the build service's access, which works for Claude in Slack, is missing. The platform lead wants them to have it, ideally only for sessions in the studio's self-hosted build environment.

The access lives in a Claude Tag bundle, a named set of connectors, allowed domains, and similar access. Turning on the bundle's **Everywhere** switch, under **Where it applies** in **Organization settings > Claude Tag**, extends it to other cloud sessions, such as those started at claude.ai/code.

The switch is wider than the lead hoped. It also reaches cloud sessions in Anthropic-hosted environments, and while **Everywhere** is on, the bundle can't be limited to the sessions of one self-hosted environment. This is a listed limit of the self-hosted Agent Proxy, the public beta proxy that lets Claude Code sessions on self-hosted runners use bundles.